Keeping context consistent from one interaction to the next, and reaching external resources in a standard way, are both things an AI system can gain from a shared protocol. An open one exists for this purpose. It standardizes how applications hand context to large language models and offers a single approach for hooking models up to varied tools and data sources, much as USB-C offers a common port. Its name is the Model Context Protocol (MCP).